**Code review: a Python listener for Claude Managed Agents**

The submission below uses the Python SDK to send work to a Claude Managed Agents session and print the reply from the session event stream (beta, header `managed-agents-2026-04-01`).

```python
message = {
    "type": "user.message",
    "content": [{"type": "text", "text": "Summarize the repo README"}],
}
client.beta.sessions.events.send(session.id, events=[message])

with client.beta.sessions.events.stream(session.id) as stream:
    for event in stream:
        if event.type == "agent.message":
            for block in event.content:
                print(block.text, end="")
        elif event.type == "session.status_idled":
            break
```

**Comment 1: the send happens too early.** Anything the session emits between the send and the moment the stream opens is not delivered on this stream. Move the `send` call inside the `with` block to remove the race.

**Comment 2: the idle event has the wrong name.** `session.status_idled` belongs to webhooks, whose event types are separate from the stream's. On the stream, match `session.status_idle`.

**Comment 3: errors are ignored.** A session reports errors with `session.error`. Handle it, and guard against a missing `error` value.

**Comment 4: blocks are not filtered.** Print `block.text` only for blocks of type `text`.

The revised version, reusing `message`:

```python
with client.beta.sessions.events.stream(session.id) as stream:
    client.beta.sessions.events.send(session.id, events=[message])

    for event in stream:
        match event.type:
            case "agent.message":
                for block in event.content:
                    if block.type == "text":
                        print(block.text, end="")
            case "session.status_idle":
                break
            case "session.error":
                print(event.error.message if event.error else "unknown")
                break
```

The loop now ends either when the agent goes idle or when the session reports an error.